Sofia is a developer at a bike rental company with one free afternoon before a demo. Her team already has an MCP server, and she knows which jobs staff repeat most: booking a group ride and rescheduling a rental. She wonders whether she can have something working for Claude in time.

Anthropic's Complete Guide to Building Skills for Claude says she likely can. Someone who has an MCP server and knows their top 2-3 workflows can use skill-creator, a skill that helps build and iterate on other skills, to build and test a functional skill in a single sitting, often in 15-30 minutes. The estimate rests on both conditions, and Sofia meets them. She gets skill-creator, available in Claude.ai via the plugin directory or as a download for Claude Code, and describes her two workflows to it.